**Design note: why MCP Interest Groups have no end date**

SEP-1302, a Model Context Protocol (MCP) governance proposal created on 2025-08-05, gave Interest Groups (IGs) and Working Groups (WGs) different expectations and lifecycles. This note describes the design as accepted; the proposal is a historical record and omits later changes.

**Starting conditions.** Two systems had grown up separately. The Steering group managed collaborative groups in Discord channels, among them security, auth and agents. The "CWG Discord" ran a semi-formal process for grassroots efforts including hosting, UI, tool-interfaces and search-tools. Once SEP-994, an earlier MCP proposal, led to the Discord communities merging, the initiatives needed a single approach in which everyone knows what "working group" or "interest group" means and what weight a reference to one might carry. Creation and retirement also needed a standard process.

**Two motivations.** The CWG experience had shown two very different reasons for starting a group: brainstorming possible problems, and pushing forward specific solutions. SEP-1302 assigned the first to IGs and the second to WGs.

**Shared purposes.** The groups exist to provide high-signal discussion spaces, where people who opt into notifications and meetings find most content relevant and can both contribute experience and learn from others. They also exist to establish norms, expectations and single points of involved leadership for progress toward concrete deliverables. The structure was intended to support cross-group initiatives too, such as a calendar of live meetings.

**Result for IG retirement.** An IG has a single retirement condition: community moderators or core+ maintainers decide that it is failing to meet expectations. Absent that decision the group carries on, which means successful IGs live on in perpetuity.